To explain why a pending connector review seems to have vanished, think back to recent changes to the OAuth app that your live server uses. If one of them started a review of the app, it canceled the open request for sign-up from your connector, which is part of the Signing in with Claude beta. The visible sign is that the affected connectors read **Test link only** or **Not approved** again. Let the app review finish, and then make a new request for the connector review.